Context editing, which selectively clears tool results and thinking blocks from conversation history, is supported on these platforms, each at beta status:

- Claude API
- Amazon Bedrock
- Amazon Bedrock (bedrock-runtime)
- Claude Platform on AWS
- Claude Models on Google Cloud (Anthropic managed)
- Claude Models on Google Cloud (Google managed)
- Microsoft Foundry

None of the seven offers the feature at a status other than beta.